Ending a live stream cleanly from the backend's side is an explicit step in Zoom Realtime Media Streams (RTMS) since the protocol changes of March 2026. As the zoom-rtms skill explains it, in the partner-built Zoom plugin of the GitHub repository anthropics/knowledge-work-plugins, this graceful client-initiated shutdown uses the signaling socket and a request-response pair: the request is `STREAM_CLOSE_REQ`, and the reply to wait for is `STREAM_CLOSE_RESP`.